**Q: I've shipped plenty of WebView apps, so this is just a sanity check. With Zoom Virtual Agent on Android, the user context goes in early and the bridge script waits for a ready event from the SDK. Have I got that right?**

A: You have. The virtual-agent skill in the Zoom plugin for Claude, part of Anthropic's knowledge-work-plugins repository, treats these as two separate injections with different timing. Step 3 of its Android WebView lifecycle is to inject the user context config before page interaction. Step 4 is to inject the bridge script on the `zoomCampaignSdk:ready` event. Both come after the intent is built and the WebView is configured, and both precede the step where the app handles callbacks via `@JavascriptInterface`.